"Double-ordering a slow item buries cash for years," which is why a reorder quantity has to have any stock already on its way subtracted from it. Items that are not selling at all, called zero-velocity items, are not to be reordered. Both rules are given to Claude in the list of things not to do in restock, a skill in Anthropic's Small Business plugin that turns sales data into a reorder decision.